**Q: What's `browser_toolset_20260801`? Does Anthropic run the browser for me, and is it just screenshots?**

It's the browser use tool, launched August 19, 2026, on the Claude API. You supply the browser: this is a client toolset that drives a browser hosted by your application. Its scope is the browser viewport, not an entire desktop.

Screenshot-and-click control is only the base layer. The tool also reads the page itself, including the accessibility tree, elements, forms, and tabs. On top of that it added element references, form input, tab management, download reporting, and file upload, which is opt-in. The launch models were Claude Fable 5, Claude Mythos 5, Claude Opus 5, Claude Sonnet 5, and Claude Opus 4.8.